The ap-processor skill in Anthropic's small-business plugin ranks the evidence for coding a vendor bill (assigning its account, class and job) in five steps. First is the vendor's history in this ledger. Second is the purchase order (PO), which carries the job code when written against a job. Third is the line detail. Fourth is the owner's stated rule, which holds until the owner changes it. Fifth, when nothing above applies, Claude is to ask. The instruction is to use the strongest available signal and stop, because "stacking weak signals produces confident nonsense."